**Q: I want to benchmark budget-aware agents across as many Claude models as possible. Which platform gives me the widest selection?**

Use the Claude API. Its model list for task budgets (beta) is the broadest, at 15 models: Claude Fable 5.2, 5.1 and 5; Claude Mythos 5.2, 5.1 and 5; Claude Mythos Preview; Claude Opus 5.6, 5.5, 5, 4.8 and 4.7; Claude Sonnet 5.6 and 5.5; and Claude Haiku 5.5.

No other platform lists Claude Mythos Preview for this feature, so a benchmark that includes it has to run on the Claude API. Task budgets are advisory token allowances for an agentic loop. Each Messages API request sets `output_config.task_budget` and carries the beta header `task-budgets-2026-03-13`, and the smallest accepted `total` is 20,000 tokens on every supported model.